A yoga studio owner on a free design plan wonders which subscription she needs before Claude can place her own class photos into social posts. The canva-creator skill, part of Anthropic's small-business plugin, has a Canva API reference that sorts features by tier.

According to that reference, all four Canva tiers (Free, Pro, Teams and Enterprise) can create designs and list their own designs. User asset upload needs Pro, Teams or Enterprise, so her Free plan does not cover her photos.

Three features are Enterprise-only: reading brand templates, autofilling brand templates (filling a template's variable fields to make a new design), and uploading assets to the brand kit. Moving to Pro or Teams would let her upload photos as user assets, but those three features would remain unavailable.